**Q: I keep switching between my terminal and Slack all day. Is there anything that lets Claude Code work with Slack directly, and where would I find it?**

Yes. The Slack plugin integrates Slack with Claude Code and provides tools to search, read, and send messages in Slack. Its files are kept under `partner-built/slack` in Anthropic's `anthropics/knowledge-work-plugins` repository on GitHub.

The plugin's README lists two prerequisites for Claude Code users: the Claude Code CLI must be installed, and you need access to a Slack workspace whose admin has approved MCP integration. When the plugin loads, it configures the Slack MCP server automatically and prompts you to authenticate into your workspace via OAuth.